**Q: Zoom Video SDK, web. How do I check that recording is possible before trying it?**

Call `canStartRecording()` on the recording client, the object that `client.getRecordingClient()` returns after you join a session. The method checks whether cloud recording is available, and a false result means that cloud recording is not enabled for the session. The cloud recording guide in the Zoom plugin, part of Anthropic's knowledge-work-plugins repository, gives this example for the Zoom Video SDK for Web:

```javascript
const canRecord = recordingClient.canStartRecording();

if (!canRecord) {
  console.log('Cloud recording not enabled for this session');
}
```

The guide calls it without `await`. Its example `RecordingManager` class runs the same check before starting a recording.